A language-tutoring app has learners who wander off mid-lesson and come back much later. The developer keeps each lesson's conversation on the Claude API's servers and wonders whether he must write recovery code for when that stored conversation can no longer be picked up.

He is using message threads (beta), where a create request stores the full conversation and continue requests send only new messages. The SDK thread helper already recovers from three errors on a continue request:

- `thread_not_found`
- `thread_already_continued`
- `thread_continue_in_flight`

On any of these, the helper replays: it sends the full conversation once in a new create request. That covers the returning learner, because `thread_not_found` is the 404 error that the API returns when it can no longer continue a thread. His app needs no handler of its own for that first replay.